**Where to ask about consumption tax treatment for Anthropic services**

A Japanese business may want to know how to treat the 10% Japanese consumption tax (JCT) that Anthropic applies to all invoices from April 1, 2026 onwards. Inquiries about this tax are routed by subject. When the subject is consumption tax treatment, the question goes to the tax officer or accountant of the customer's own company.